**Leaving room for judgment in a skill's output format**

Some skills benefit from adapting their output to the case at hand, so their template should invite changes. A sample report template does this through its wording. It begins with "Here is a sensible default format, but use your best judgment:", fills headings with placeholders like "[Adapt sections based on what you discover]" and "[Tailor to the specific context]", and closes with "Adjust sections as needed for the specific analysis type." That is the flexible variant of the Template Pattern in `output-patterns.md`, a skill-creator reference in Anthropic's anthropics/financial-services repository.